**Briefing: credentials and storage advice in the Zoom plugin's iOS Meeting SDK reference**

*What it is.* The Zoom plugin is a partner-built Claude plugin that helps plan, build and debug Zoom integrations. It lives in Anthropic's GitHub repository anthropics/knowledge-work-plugins, and its iOS Meeting SDK material includes a reference of environment variables.

*What it covers.* Six variables are listed, each with its purpose:

- `ZOOM_SDK_KEY`: SDK signing identity
- `ZOOM_SDK_SECRET`: server-side signing secret
- `ZOOM_MEETING_NUMBER`: meeting identifier
- `ZOOM_MEETING_PASSWORD`: meeting passcode
- `ZOOM_ROLE`: signature role
- `ZOOM_ZAK`: host authorization token

*The signing pair.* The key and the secret are both required. A developer finds them together by opening Zoom Marketplace, going to the Meeting SDK app and looking under App Credentials. They are the only two of the six variables whose values are listed as coming from Zoom Marketplace.

*Storage advice.* Two notes accompany the list, and they differ in strength. The first is unqualified: secrets are to be kept server-side only. For a team building an iOS app, that places `ZOOM_SDK_SECRET` on the server and out of the app. The second note is a recommendation to consider, namely that the app's memory should store only short-lived meeting tokens. The reference does not say which of the six variables count as such tokens, and it gives no lifetime for them.